**Q: New to the Claude API. Our input token bill is high because we put everything the model might possibly need into each prompt. Is there a general approach to trimming that?**

Yes, it's called progressive disclosure: give the model what the task requires and let it fetch anything else on demand. For example, a large reference document included in every prompt can move behind a tool or skill, so the model retrieves sections when it needs them. Rarely used tools can go through tool search with `defer_loading`, which loads their definitions only when needed. Large tables can be mounted with the Files API and processed with code execution, so only the answer enters context. Each technique has situations where it doesn't pay, so check those first.